**Q: If we leave the Claude API for a cloud provider, do we have to rebuild the tools our workers execute? Self-hosted Claude Managed Agents.**

No. The tools that your workers run are available with every inference provider, the backend that answers your server's model calls. Custom tools and MCP tools are just as portable, so all three kinds work on `anthropic`, `bedrock`, `vertex`, `foundry`, and `gateway`.

The built-in `web_search` and `web_fetch` tools are different, because only some providers support them. That makes the portable tools useful as a substitute: when your provider lacks one of the web tools, give the agent web access through a custom tool or an MCP server instead.